Managed Agents on Claude Models on Google Cloud (Anthropic managed) carries two limits worth checking early. Fast mode in Managed Agents there is restricted to Claude Opus 5.5, even though Claude Fable 5.2 and Claude Mythos 5.2 have fast mode in Messages API requests on the same platform. Managed Agents webhooks are unconfirmed, which means they are not verified either way. Look at the webhooks documentation, and unless it names this platform, test them before relying on them.